An IT director had organized her department's work into clear projects and wondered what an AI agent would need in order to act on it. Anthropic's article about Asana's human-agent teams, published September 29, 2026, says that once work is structured, agents can act on it with three capabilities. The first is persistent memory. The second is credentials of their own. The third is shared context. These three were originally described in the first post of Anthropic's series on human-agent teams, titled "Building effective human agent teams." At Asana, the structure comes first: employees talk unstructured material through with Claude and move it into Asana projects and tasks, and agents with these capabilities then act on it.